`allowed_roots` and `read_only_roots` are the directory lists that `AgentToolContext`, an SDK helper for Claude Managed Agents self-hosted sandboxes, applies to file tools. The `read`, `write`, `edit`, `glob` and `grep` tools can reach only the working directory plus `allowed_roots` (also spelled `allowedRoots` / `AllowedRoots`, depending on the SDK). In addition, `write` and `edit` refuse paths under `read_only_roots` (`readOnlyRoots` / `ReadOnlyRoots`). The SDK's `EnvironmentWorker` adds the session's memory store directories to these lists without your involvement.